The `/new-sdk-app` command, from the Agent SDK Development Plugin in anthropics/claude-plugins-official, has Claude give the user a getting-started guide once setup of a Claude Agent SDK application is complete and verified. Its next steps cover how to set the API key and how to run the agent. For TypeScript, the command lists two options:

```bash
npm start
```

```bash
node --loader ts-node/esm index.ts
```

For Python, it lists one:

```bash
python main.py
```